**Writing a raw HTTP client, no SDK. Which credential goes in which header for the Claude Admin API?**

There are three credentials:

- **Console Admin API key** (starts with `sk-ant-admin...`): send it in `x-api-key` or in `authorization: Bearer`.
- **Personal key or service account key scoped to the organization**: the same choice of `x-api-key` or `authorization: Bearer`.
- **Access token with the `org:admin` scope**: send it in `authorization: Bearer`.

The Bearer header therefore works for all three. The credentials aren't interchangeable everywhere, though. The service-account, federation-issuer and federation-rule endpoints take only the `org:admin` access token, so neither kind of key works there. By default, the same restriction applies to sensitive actions in a Claude Console organization, such as inviting a member.